The `anthropic-version` header is an optional string on the Claude API's Get Artifact Activity endpoint, `GET /v1/organizations/analytics/artifacts`, which returns one UTC day of artifact-creation activity. The endpoint's example request sets it to `2026-10-21`:

```bash
curl -G https://api.anthropic.com/v1/organizations/analytics/artifacts \
    -H 'anthropic-version: 2026-10-21' \
    -H "Authorization: Bearer $ANTHROPIC_API_KEY" \
    -d 'date=2026-09-01'
```

This endpoint does not require the header, whereas an API key with the `read:analytics` scope is required.